**PDF token estimate: the per-page arithmetic**

A PDF token estimate for the Claude API adds two per-page figures. Text typically accounts for 1,500–3,000 tokens on each page, depending on content density. The image made from each page adds at most 1,568 visual tokens. For a 10-page document, that works out to a typical 15,000–30,000 text tokens plus up to 15,680 visual tokens. The text range is typical rather than fixed, so token counting is the way to estimate the cost of one particular file.